The engineering lead at a nonprofit looks at the long list of free libraries under her AI agent and cannot tell which are still looked after. Checking each by hand would take too long. Anthropic's guide "Zero Trust for AI Agents" advises evaluating the security health of every dependency that agent infrastructure loads, because most software supply chains are mostly open source and most open-source projects have no service-level agreement. The tool it points to is OpenSSF Scorecard. Scorecard automatically scores each dependency on signals like branch protection, fuzzing coverage, signed releases and maintainer activity. It runs in CI (continuous integration, the automated build pipeline), and it helps identify unmaintained packages, which is the question she started with.